**My wrapper script sends SIGTERM to Claude Code in print/SDK mode and checks for exit code 143. I heard the SIGTERM handling changed in 2.1.236. Is the exit code still the same?**

It is. After the change in Claude Code 2.1.236, the process still exits with code 143 on SIGTERM in print/SDK mode, and any running commands are still terminated. What changed is what gets recorded before exit. Claude Code no longer writes an interrupted turn, and it no longer writes synthetic tool denials. Your exit-code check keeps working, but anything that looked for those records after a SIGTERM will not find them from 2.1.236 onward.